Over $14 billion in combined annual revenue and more than 3,000 brands: these are the figures a helpdesk vendor gives for its customer base in the Claude marketplace. Kimberly-Clark, Aeons, Pela, Lomi, Lashify, Shinesty, Jones Road and Ridge are listed among the brands that handle their customer support on the platform. The revenue figure belongs to the customers taken together, not to the vendor. Both numbers are Richpanel's own claims, made on its Richpanel AI listing.